A car-maintenance log has an odd bug: a person starts connecting from Claude, leaves to approve, comes back to the company's server, and the server no longer remembers what Claude asked for. This symptom in sign-up from your connector, part of the Signing in with Claude beta, has two known causes, both in how the server handles sessions.

The first is the session cookie. If it is set to `SameSite=Strict`, the developer should change it to `SameSite=Lax`. The second is a session reset. If the server resets the session at login, Claude's authorization request has to be carried over to the new session. After making the changes that apply, the developer can click **Test again** on the connector's test page on claude.ai, choose **Continue with Claude**, and complete the connection.